An advisor thread is what Claude Managed Agents (beta) spawns when a session's primary thread consults its advisor, a model that supplies guidance mid-turn. The 25-child-thread limit doesn't apply to these threads, yet they are listed in the session's thread list. Two fields identify one. The `parent_thread_id` field is the primary thread, and the `agent` field takes the advisor form with the model that was configured. With `claude-opus-5-6` set as the advisor, `agent` looks like this:

```json
{"type": "advisor", "model": "claude-opus-5-6"}
```

Advisor models can't be used on Amazon Bedrock.